Reviewing a colleague's Python MCP server for a library catalogue, Owen notices that the book search returns a structured object while the author search returns loose text, and that both tools contain nearly the same formatting code.

Three items in the Implementation Quality checklist of the mcp-builder skill's Python MCP guide (anthropics/skills) flag these problems. Return types must be consistent across similar operations, so the two searches should hand back the same kind of result. Outputs must be properly validated and formatted. Common functionality must be extracted into reusable functions. On that last point the guide is firm elsewhere too: "NEVER copy-paste similar code between tools". Owen's review therefore asks for one shared formatting helper, called by both searches, and a matching return type for each.